**I asked Claude for a plan, then realized I want something different from it. Do I have to start a new chat?**

No. You can change Claude's goal in the middle of a conversation, as your view of what would help most develops, while your own goal stays the same. The Claude Academy course AI Fluency for Scientists (beta) does this in a chat where Claude was first asked for a step-by-step plan for improving work quality with AI. The follow-up prompt is:

```
Actually, your goal is to give me a list of five experiments I can try to use AI to improve the quality of my work, with a clear hypothesis for each.

Base them on what I want from AI: [what you want AI to help with, and what you will keep]
```

Your aim is still better-quality work, and only the request to Claude has changed.